**Q: Is there a way to see my Claude API rate limits, and how much is left, from the response itself?**

Yes, two families of response headers carry that information. Headers matching `anthropic-ratelimit-*-limit` show your limits, and headers matching `anthropic-ratelimit-*-remaining` show the quota you have remaining. The `*` is a wildcard, so match on the prefix and suffix. This Python snippet prints both families from a mapping of response headers called `headers`:

```python
for name, value in headers.items():
    n = name.lower()
    if n.startswith("anthropic-ratelimit-") and n.endswith(("-limit", "-remaining")):
        print(n, value)
```

Check them when you get a 429 `rate_limit_error`, together with `retry-after`, which gives the seconds to wait before the next attempt.